**Which beta applies when messaging through an MCP tunnel?**

Calling a private Model Context Protocol (MCP) server through a research-preview MCP tunnel on Claude Platform changes just one thing in a Messages API request: the server's `url` inside `mcp_servers`. Everything else, the body and the `anthropic-beta` header included, follows the ordinary MCP connector format, so the beta is an MCP connector one such as `mcp-client-2025-11-20`. The value `mcp-tunnels-2026-06-22` is a different beta, and it belongs to the Tunnels API.